# Worked example: tracing a Claude for M365 diagnostic record back to its session

An administrator at a Claude Enterprise organization finds a diagnostic log record in the custom OpenTelemetry collector that receives telemetry from Claude for Outlook. The add-in sends such records when it logs a warning or an error. Besides the resource attributes, each can carry fields that locate the problem.

**Where did it happen?** She reads `component`, the part of the add-in that logged the record. The fields `office.platform` and `office.host_detail` give the Office platform and, in Outlook, the Outlook client, when the add-in recorded them.

**What failed?** She checks `error_type` for the add-in's error category and `tool_error_type` for the tool's failure class. The error's name, usually its class name, is in `exception.type`. Where present, `error_code` holds a code from Office or the failed request, and `http_status` the status of a failed HTTP request.

**Which tool?** Here `tool_name` has the form `mcp__<server>__<tool>`, which identifies an MCP connector tool. Spans record the same tool only as `mcp_tool`. Had the collector come from an administrator-managed settings document without the `toolDetails` (tool inputs) category, the server and tool parts would be hashes, stable for each tool, and a `body.length` attribute would give the message length.

**Which code?** The `stack_frames` attribute lists up to three frames, each with a function name, a script file or URL, and a line number, but no error message. By default URLs keep only scheme, host, port, and path. A `pane_crash` record places an uncaught error in the add-in's own scripts by file name, line, and column through `code_position`, `code_positions`, and `react.component_positions`.

**Which session?** She matches `session_id` to `session.id` on spans. Likewise, `surface` equals `agent.surface` and `vendor` equals `agent.vendor`.